Timing decides whether a growing chat with Claude can be summarized. The summarization request sends the conversation as it stands, so it faces the same context window as any other request to that model. An application should therefore trigger the summary while there is still room, at a limit set close to its true input budget, and not as a reaction to overflow. This size requirement belongs to on-demand compaction, a Claude API beta enabled with `compact-2026-09-04`.